A user who tries to pass round or wave settings to the single-session skill of Anthropic's math-proof plugin is meant to get a one-sentence explanation and a halt, since such settings are for `/math-proof:siege`. The check in `/math-proof:solo` fires on any leading NAME=value token other than `DIR=path`, with NAME made of at least two capital letters and underscores and a whole number as value. When that token really belongs to the problem, the suggested workaround is giving the problem as a file path.